A marketing agency keeps staging and production in separate Claude Platform workspaces. After a rehearsal in staging, where Claude prepared campaign spreadsheets in its sandbox, a developer plans to copy the sandbox's ID into the production settings and carry on from there.

That plan crosses a boundary. Containers of the code execution tool are scoped to the workspace of the request, which is the same scoping that the Files API follows. The rehearsal's container belongs to staging.

The agency should store container IDs per workspace and pass an ID in the top-level `container` parameter only on requests from the workspace it came from. For the first production request, omit `container` so that a new one is created, then save the `id` from the response's `container` object. Either environment's container expires 30 days after creation.